The template guide of the Prior Authorization Review skill (anthropics/healthcare repository) gives two tips on getting a custom notification letter template to work properly. Placeholders, the bracketed tokens that are replaced automatically, should be kept exact in both spelling and brackets, as in `[MEMBER_NAME]`. Templates should also be tested, which the guide suggests doing by running a test prior authorization request to verify the formatting.